**Q: First rollout for me. What has to be ready before I switch the Enterprise Admin Console to Claude Models on Google Cloud (Anthropic managed) for Claude Desktop?**

Three things come first:

1. **Versions.** Update every device to Claude Desktop 19.9903.0 or later. In-app Google sign-in, where users click **Sign in with Google Cloud** in the app, needs 19.28495.1 or later on every device.
2. **Firewall.** Allow the hosts listed on the **Google Cloud (Anthropic managed)** tab under Inference provider hosts.
3. **A test.** Set up your authentication method (in-app Google sign-in, gcloud sign-in, a credentials file, or a helper script) and test the connection in the app on a device that the console doesn't manage.

After that, enter the connection in the console with the credential settings you tested.